**`/login` again to extend an older sign-in to plugins**

`/login` signs Claude Code in with your claude.ai account. A sign-in made on an earlier version of Claude Code doesn't cover plugins until Claude Code renews it in the background, so plugins from claude.ai won't sync to the terminal before then. Running the command again gets you access sooner:

```
/login
```

Plugin sync then begins the next time you start Claude Code.